**List Connector Request Requesters (beta Claude API)**

List Connector Request Requesters is the beta Claude API endpoint at this path:

```
GET /v1/organizations/connector_requests/{directory_connector_id}/requesters
```

It lists the organization's members who asked for the directory connector named by `directory_connector_id`. The list holds one entry per request, and the entries run from newest to oldest. Its scope is a single directory connector per call.